Fifteen minutes after starting a rehearsal, a conference presenter sees no new code on the output branch and considers stopping the run. With riv2025-long-horizon-coding-agent-demo, the archived agent that builds apps from GitHub issues, that quiet period is expected. Its CLAUDE.md, whose status dated 2026-02-26 lists the model as `us.anthropic.claude-opus-4-6-v1`, notes that the agent takes 20 to 30 minutes before its first commit.

The delay comes from the agent building up a large batch of files before committing. Once commits exist, a background push loop and a post-commit hook handle pushing them. The presenter can check the output branch, `agent-runtime`, for recent commits:

```bash
gh api "repos/KBB99/riv2025-long-horizon-coding-agent-demo/commits?sha=agent-runtime&per_page=5" \
  --jq '.[] | .sha[:8] + " " + .commit.author.date + " " + (.commit.message | split("\n")[0])'
```